Three teams at a furniture maker want Claude: one writes assembly instructions, one drafts catalogue copy, and one summarizes factory shift notes. Their workloads sit in three Kubernetes namespaces and hold SPIRE identities. The quick fix on the table is to shorten the existing path pattern until it covers everyone.

With Workload Identity Federation for the Claude API, the recommended layout is different: each namespace gets a federation rule of its own and an Anthropic service account of its own. A federation rule matches the SPIFFE ID in a workload's token and maps it to a service account.

| Namespace | `subject_prefix` | Target |
|---|---|---|
| `manuals` | `spiffe://prod.example.com/ns/manuals/*` | first `svac_...` |
| `catalogue` | `spiffe://prod.example.com/ns/catalogue/*` | second `svac_...` |
| `factory` | `spiffe://prod.example.com/ns/factory/*` | third `svac_...` |

Every rule also sets `audience`. Each workload receives the `fdrl_...` ID of its namespace's rule in `ANTHROPIC_FEDERATION_RULE_ID`.